`ListInteractions` and `InteractionDetail` are the two read operations under the Interactions tag of the Zoom Quality Management API, according to the Zoom plugin's `quality-management.md` reference in Anthropic's knowledge-work-plugins repository. `ListInteractions` lists interactions, and `InteractionDetail` views an interaction's detail. Their methods and paths, in that order, are:

```
GET /qm/interactions
GET /qm/interactions/{interactionId}
```